Tobias writes short-lived automation scripts. Each one connects to a server, fetches a list of tools, and exits. An introductory round trip before the real request feels like wasted time to him, and he wants to know whether he can drop it.

With the Model Context Protocol (MCP) specification version 2026-07-28, he can. The introductory request is `server/discover`, which reports a server's versions, capabilities, and identity, and clients are not required to call it. A client may send any RPC directly, such as `tools/list`, and then deal with `UnsupportedProtocolVersionError`, which comes back when the server doesn't support the protocol version the client asked for.

Tobias adds handling for that error and removes the extra call. One exception would apply if his scripts used stdio and supported both modern servers and legacy `initialize`-handshake servers: such a client SHOULD send `server/discover` first.